**Postmortem: blank columns in a per-group dashboard built on the Compliance API**

**Summary.** A dashboard for a Claude Enterprise organization showed each group's members beside their saved Claude instructions and sessions. Three columns were blank or incomplete.

**How the job worked.** It paged through List Compliance Groups (`GET /v1/compliance/groups`), which covers both role-based access control (RBAC) groups and SCIM-provisioned groups. It then called List Compliance Group Members (`GET /v1/compliance/groups/{group_id}/members`) once for every group. Both lists accept the `limit` and `page` parameters of the organization users endpoint. A single-group refresh used Get Compliance Group, which returns one group by ID.

**Defect 1: email.** One parser read `email` everywhere. Member records do have `user_id` and `email` at the top level. Records from the beta, Enterprise-only endpoint `GET /v1/compliance/organizations/{org_uuid}/user_preferences` place `id` and `email_address` inside a `user` object. The job now joins `user_id` to `user.id`.

**Defect 2: names.** The job expected a full name with each member. It now looks the person up in the organization users list.

**Defect 3: sessions.** Matching `user_id` to `user.id` worked for local sessions and for user-owned remote sessions. Agent-owned remote sessions hold a human's ID in `started_by_user.id`, and only when one was recorded. The join now checks that field and tolerates its absence. No conversion was needed elsewhere, as the Activity Feed, chat list and remote session list accept `user_id` as it is.

**Follow-up.** Preference lookups now go out in batches of at most 10 IDs in `user_ids[]`, with `include_unset=true` so that current members lacking a value still return a row. A `null` in such a row means the value is either unset or withheld.